On Claude Opus 5.6, adaptive thinking carries a caution for calculations. If a prompt asks for only a number and effort, the setting for how often and how deeply Claude thinks, is `low` or `medium`, the model occasionally skips steps and gets the result wrong. Having Claude Opus 5.6 work out its calculations prevents the error.